File contents, skill contents, batch results, the conversation history of sessions, and the contents of memory stores are all readable by a principal with wildcard read permissions on Claude Platform on AWS. The access spans every workspace, not a single one. It comes from the `Get*` and `List*` entries in three AWS managed IAM policies, namely `AnthropicInferenceAccess`, `AnthropicLimitedAccess`, and `AnthropicReadOnlyAccess`.